A backend programmer is designing a database table to hold descriptions of files from Claude chats and needs to know which columns to create. The Claude Compliance API returns chat file metadata as a `FileRetrieveResponse` object with nine fields:

- `id`: the file ID
- `claude_chat_ids`: the chats the file is attached to
- `created_at`: the creation timestamp, in date-time format
- `filename`: the display name, or null if not set
- `md5`: a hash recorded at upload time
- `message_ids`: the chat messages the file is attached to
- `mime_type`: the MIME type
- `purview_sensitivity_labels`: the Microsoft Purview sensitivity labels at upload
- `size_bytes`: the size in bytes

Her columns for `filename`, `md5`, `mime_type`, `purview_sensitivity_labels` and `size_bytes` must accept null values. The object comes from `GET /v1/compliance/apps/chats/files/{claude_file_id}`.